Marcus manages a claims team whose assistant runs Opus 5.5 at high effort, the setting for how thorough the model is, on every file. Most files are routine, and he wonders whether easing off on those would cost correct decisions.

The Claude Cookbook's latency test, published November 2, 2026, tried this on the Claude API. Opus 5.5 decided four claims in one conversation, and only the fourth was hard. At high effort throughout, the conversation took 17.3s. Running the first three at low and raising effort for the fourth took 13.0s, 4.3 seconds sooner, and the first three claims finished 3.3 seconds faster. Both versions got 20/20 decisions right.

Marcus's developers can do the same with adaptive thinking and the `mid-conversation-output-config-2026-07-01` beta, appending `{"role": "system", "content": [], "output_config": {"effort": "high"}}` before the hard claim. Latency varies with service conditions, so his numbers may differ.